**Having Claude press keys or rotate a simulated iOS device in Claude Desktop**

Working with an iOS app can call for pressing Return, Delete or an arrow key, turning the device, or bringing the on-screen keyboard up and putting it away again. Claude can carry out each of these actions in the iOS Simulator from Code in Claude Desktop. The abilities were added in v3.6556.1, released on 2026-10-22.